A data-minded engineer at a toy retailer set limits on deep-dive analysis in the config, switched her assistant to a different runtime, and now wonders which settings still take effect.

On the Agent SDK runtime of the merchant agent (`merchant_agent_sdk`, in Anthropic's anthropics/commerce-agents repository), analysis is a subagent. With `enable_analysis` on, `run-analysis` works over the read tools in a context of its own, and the analysis budgets on the config do not apply to it. Two other features differ from the Messages API runtime as well. Memory extraction is not applied, so the host calls `toolset.memory` for it. `thinking_mode` is not applied either; the effort is passed as `options.effort` instead.